**Q: My redirect URI for Claude Linked billing got hit with `error=...` and no code. I assume the customer is linked anyway since they reached my callback?**

They aren't. With Linked billing (part of Claude Platform OAuth, in beta), a connection is the link between a customer's Claude organization and one of your user profiles. When the callback from `auth.claude.com` has an `error` parameter where the code should be, no connection was made, and you have no code to exchange.

Look for the error after you validate the callback's `state` and `iss`, and before you attempt the code exchange. In Python, where `params` is a dict of the callback's parameters:

```python
if "error" in params:
    raise PermissionError(params["error"])
```